Every retry in a warehouse safety training bot returns a good answer, so the on-call engineer sees a green dashboard. The invoice tells another story: some retries after refusals paid the full price for caching the training manual.

The bot uses best-effort retries with fallback credit, the Claude Platform beta (header `fallback-credit-2026-07-01`) in which a refusal's token discounts caching on the next model. A best-effort retry does not fail when its token fails. It succeeds and is billed at the normal price, so success counts can't reveal the problem. The response explains the cause in this field, which the engineer should log for each retry:

```
usage.fallback_credit.status.reason
```

The log helps fix future retries only, since a retry served at the normal price is never credited afterward.